An IT administrator at a publishing house keeps an Admin API key for organization chores. He tries it in a new script that grants a build bot access to a workspace, and the credential is refused.

The key is the wrong kind of credential. Add Workspace To Service Account, the beta Claude API endpoint at `POST /v1/organizations/service_accounts/{service_account_id}/workspaces`, does not accept Admin API keys. It requires an OAuth access token that carries the `org:admin` scope, and there are two ways to get one. He can log in from the command line:

```bash
ant auth login --scope org:admin
```

The other route is a workload identity federation rule. Whichever he picks, the resulting token is the one his script sends in the `Authorization: Bearer` header.